Where a Zoom App keeps its OAuth tokens on the server depends on how it is deployed. A simple single-server app can use an encrypted session, which is tied to the server process. Serverless apps on Firebase or Lambda fit Firestore or DynamoDB, which are persistent and managed. Complex apps with user accounts suit an encrypted database, giving full control and encryption at rest. For production on multiple server instances, the partner-built Zoom plugin's security guide recommends Redis, describing it as fast and scalable with TTL (time-to-live) support.